An unfinished or failed certificate authority (CA) replacement, or a lost CA, can leave a proxy on a Claude Enterprise MCP tunnel, even one on an added host, serving the previous server certificate. Printed fingerprints may not reveal this. A second sign is an install, connected to the tunnel at some point, whose output is blank or absent from the Owner's **Certificates** list. Under either condition, the engineer and Owner checking a token leak consult their records and add the old CA's fingerprint to the list.